Subframe's plugin for Claude includes tools for managing design assets such as fonts, icons and images. The tools for bringing assets in are `add_fonts`, `add_icons`, `add_images` and `create_asset_upload`. Matching removal tools appear in the plugin's Claude marketplace listing as well: `delete_fonts`, `delete_icons` and `delete_images`.